# Four values that tie an EFS storage stack to Anthropic

Enterprise Frontier Safeguards (EFS) can keep retained data, transcripts and review files in an Amazon S3 bucket that a customer holds. The CloudFormation template for that bucket takes four parameters that determine whether Anthropic can reach it.

**`OrganizationId`** is the Anthropic organization id. The AWS Organizations id is the wrong value. It has 1 to 128 lower-case letters, digits, ".", "_" and "-", and it begins and ends with a letter or digit. Every assume-role call must carry an external id made from it, so a mismatch leaves Anthropic unable to use the roles.

**`UserProfileId`** defaults to empty. A bucket meant for one customer of a company that offers Claude to its own customers must not be deployed without it. The format is `uprof_` plus 1 to 58 letters, digits and "_". Once it is set, the roles accept only Anthropic's calls for that customer. An empty value admits calls for the whole organization, possibly including the company's other customers.

**`BucketName`** allows lower-case letters, digits and hyphens, with no dots.

**`RoleDigest`** is 20 lower-case hex characters derived from the other three:

```bash
printf %s 'anthropic-efs:<OrganizationId>:<UserProfileId>/<BucketName>' | sha256sum | cut -c1-20
```

A Mac lacking `sha256sum` uses `shasum -a 256`. This command is mandatory when a `UserProfileId` is set. Otherwise, drop `<UserProfileId>` and its preceding colon, or take the value from the Claude Console. Anthropic cannot find the roles under any other digest.

To update the stack, rerun the deploy command including `--parameter-overrides`. An omitted parameter keeps its old value even when the template file holds another. After the Console's "Test setup" check has passed, a change to `BucketName`, `OrganizationId` or `UserProfileId` cuts off Anthropic's access to that bucket.